Settings chosen for one Claude model are not automatically right for another. This matters when your own code catches `stop_reason: "refusal"` and resends the request elsewhere, for instance from Claude Haiku 5.5 to Claude Sonnet 5.5. Before reusing the request, confirm that its settings suit the fallback model, using the checklist called Settings to change in your own retry. The reason is ordinary request validation, which the second model applies to the retried Claude API call just as it does to any request.